**Questions and answers: getting help when a cloud account won't link**

*Which kinds of account does this cover?*
Anthropic's Verification Portal links three kinds of cloud account: AWS accounts, Google Cloud projects, and Azure subscriptions.

*What does linking involve from start to finish?*
There are three parts. You first identify the account, then you grant verification access, and finally you verify. If the portal says “Couldn’t verify access” during linking, wait a minute and click **Try again**, because your cloud can take that long to apply the setup.

*I've tried the fix for my error and I'm still stuck. Who can help?*
Reach out to your Anthropic account team or to Anthropic support. The way to reach support is described at https://support.claude.com/en/articles/9015913-how-to-get-support.

*What belongs in my request?*
Three items belong there, whichever of the two contacts you choose:

- the name of your organization
- the ID of the cloud account
- the exact message that you got

*Is a summary of the error good enough?*
Copy the message word for word. Several portal messages sound alike when summarized. “This account is already linked somewhere else” and “Claude usage in this subscription is already linked somewhere else” are separate messages with separate fixes, and a loose description such as “it says already linked” fits both.

*Can you give an example?*
An admin whose Azure subscription was verified but not linked might see “This subscription couldn’t be linked”. That message calls for contacting the account team. The admin would send the organization's name, the subscription ID, and that sentence quoted exactly.